# What an MCP tunnel is on Claude Platform

An MCP tunnel gives a Claude agent a path to MCP servers that run inside a private network. On Claude Platform the feature is in research preview, and an organization asks for access through the form at https://claude.com/form/mcp-tunnels. Claude Enterprise customers have separate MCP tunnels documentation of their own.

The tunnel is a route. It carries traffic to one or more MCP servers, called upstream servers, and it does not host them. A team that has no MCP server running in its network must deploy one first, because the tunnel needs something to forward traffic to.

A deployment is split across two places. The first is the Claude Console, where four tasks happen: creating the tunnel, registering a certificate authority (CA) certificate, retrieving the tunnel token, and attaching the upstream MCP servers to an agent. The second is the private network itself, where the tunnel stack runs. The tunnel stack is the software on the customer's side of the tunnel, and it is deployed with either Helm or Docker Compose.

This split explains a common surprise. Clicking **Create tunnel** in the Console provisions the tunnel and opens its detail page, but no connection exists at that point. Connectivity begins only when two conditions are both met: the tunnel stack has dialed in using the tunnel token, and a CA certificate is registered on the tunnel. A stack with a valid token but no registered certificate satisfies only half of the requirement.

The number of tunnels is capped at the organization level, with a maximum of 10 active tunnels. Since a single tunnel can route to several MCP servers, the cap counts tunnels and not individual servers.